While adding request tracing to a language-tutoring app in C#, a developer hits compiler errors about unknown types: `OpenTelemetryContentMode`, `ActivitySource` and `TraceContextPropagator`. He has been guessing at imports one at a time.

OpenTelemetry tracing code for the Anthropic C# SDK, which calls the Claude API, draws on six namespaces:

```csharp
using Anthropic;
using Anthropic.Core;                      // OpenTelemetryContentMode
using System.Diagnostics;                  // ActivitySource, Activity
using OpenTelemetry;
using OpenTelemetry.Context.Propagation;   // TraceContextPropagator, PropagationContext
using OpenTelemetry.Trace;
```

`OpenTelemetryContentMode`, used when setting the client to record content, comes from `Anthropic.Core`. `ActivitySource` and `Activity`, used for the app's own spans, come from `System.Diagnostics`. `TraceContextPropagator` and `PropagationContext`, used to inject trace context into request headers when calling the API without the SDK, come from `OpenTelemetry.Context.Propagation`. The remaining three imports are `Anthropic`, `OpenTelemetry` and `OpenTelemetry.Trace`.